**Three GA4 skills that deal with scope, compared**

Several skills in GA4 Skills by Automations.app, an independent, read-only Claude marketplace plugin for Google Analytics 4 (GA4) that Google neither created nor endorses, are concerned with scope: the level, such as first user, session or event, at which a report counts things. Three of them approach scope from different reports.

| Skill | Reports it examines | What it diagnoses or produces |
|---|---|---|
| `ga4-acquisition-scope-bridge` | Acquisition reports, reconciled by first-user, session and event attribution dimensions | Why source/medium, campaign and channel totals answer different questions |
| `ga4-attributed-credit-reconciliation` | Event-scoped attribution outcomes, set against session/first-user acquisition and model changes | Fractional credits and reporting discrepancies, with no causal claims |
| `ga4-landing-view-grain` | Landing pages and page-path/content reports | Mismatched scope, repeated views, mixed hosts and web/app stream scope, plus actionable content comparisons |

The first two overlap most, since both touch first-user, session and event views of acquisition. Their starting points differ. `ga4-acquisition-scope-bridge` begins with acquisition reports and explains why their totals are answers to separate questions. `ga4-attributed-credit-reconciliation` begins with attribution outcomes at event scope, takes model changes into account, and looks at fractional credit, while stopping short of saying that one thing caused another.

`ga4-landing-view-grain` turns from traffic sources to pages. It audits whether content reports mix scopes, count repeated views, combine hosts or blur web and app streams, and it is the one of the three whose description includes building content comparisons that an analyst can act on.